**I pass hooks when my agent starts, but I can't tell whether Claude Code accepted them. Is there any confirmation I can check?**

Yes. Look at `hooks_applied` on the `SDKControlInitializeResponse` that `initializationResult()` returns in the TypeScript Agent SDK. The boolean tells you whether Claude Code registered the `hooks` that came with the `initialize` request. The SDK sends that request once as the session starts, and sends it again every time you call `reinitialize()`.

Two situations leave the field missing. Claude Code omits it when the request contained no hooks at all, and the field requires Agent SDK v0.3.238 or later, so older releases never include it.